# Review checklist for except lists in web_fetch url_sources

A Terraform configuration for the `anthropic_beta_agent` resource, part of the public beta Anthropic Terraform provider, can exclude certain tools from supplying URLs to the web_fetch tool. The exclusion is written as an `except` list inside `tools.agent_toolset_20260401.configs.web_fetch.url_sources`. The fragment below uses a placeholder custom tool named `search_tickets`.

```terraform
url_sources = {
  client_tool_results = {
    except = {
      tools = [{ name = "search_tickets" }]
    }
  }
  server_tool_results = {
    except = {
      tools = [{ name = "web_fetch" }]
    }
  }
}
```

A reviewer can check the following points.

1. **The meaning is exclusion.** Tools named in `client_tool_results.except.tools` are the ones whose results do not contribute fetchable URLs.
2. **The length is in range.** That list needs at least 1 entry and at most 128, with a different name in every entry. An empty list is rejected; "all" is the setting that leaves out no tool's results.
3. **Server tool names are valid.** The `server_tool_results` attribute covers results from web_search and web_fetch, so a name in its `only` or `except` list must be "web_search" or "web_fetch". Here web_fetch results are excluded. The attribute also accepts "none", and it defaults to "all".
4. **User messages are considered separately.** The fragment omits `user_input`, so it keeps its default of "all" and URLs in the text of user messages remain fetchable. The one alternative is "none", since `user_input` has no list form.